Ingrid updated the gateway settings for her publishing house's Claude rollout, but editors still see the old configuration in Word, and a few can't sign in. She has been testing fixes by re-uploading files to the whole tenant.

Custom manifest deployment is where most issues with the Claude for Microsoft 365 add-in surface on third-party platforms. A manifest is the file, such as `manifest.xml`, that an admin uploads to the Microsoft 365 Admin Center. The typical symptoms are an add-in that does not appear, old configuration after an update, and failed sign-in. This command diagnoses them:

```
/claude-for-msft-365-install:debug
```

The same command can sideload and validate a manifest locally. Ingrid can use it to check each change before a tenant-wide upload instead of testing on every editor.